**Pull-request checklist: Cargo changes that bring in Claude**

Reviewers can run through these checks whenever a Rust pull request adds or alters the dependency on `anthropic`, the beta Rust SDK for the Claude API.

1. **Is the resolved version 0.1.0 or higher?** Anthropic's official SDK starts there. Anything numbered 0.0.x is a community crate, and its interface is different. An author who ran `cargo add anthropic` and received 0.0.x has either an old toolchain or an old `rust-version` in the project. Ask them to run `cargo remove anthropic`, update the outdated one, and add the crate a second time.

2. **Can every build machine compile it?** Rust 1.94.1 is the minimum, and a C compiler has to be present.

3. **Did Tokio come along?** The SDK is async only, so the change should reflect both commands:

   ```bash
   cargo add anthropic
   cargo add tokio --features macros,rt-multi-thread
   ```

4. **Do the Cargo features match what the code uses?** A Cargo feature is an optional part of a crate that a project switches on. Calls to the Admin API need the `admin` feature. The mock for tests comes from `test-util` and is added as a dev dependency:

   ```bash
   cargo add anthropic --features admin
   cargo add --dev anthropic --features test-util
   ```

5. **Does the change cross a minor version?** While the SDK is in beta, a step such as 0.1 to 0.2 can alter its interface, so review the calling code together with the version bump.